After researching and reflecting on careers with Claude or another AI, a student needs a result to keep. They request a summary of possible paths drawn from the conversation, pick out 2-3 roles of real interest, and write down which skills separate their current position from the one they want. Everything is then saved to consult later. This closing stage is "Creating your career map" in Claude Academy's "AI in career planning" lesson, from the AI Fluency for Students course.